**Design note: what devices still need when the Enterprise Admin Console hosts the configuration**

**Context.** Our Claude Desktop 3P settings will live in the Enterprise Admin Console. Anthropic hosts them and our administrators edit them in a browser, so we don't deploy the configuration through an MDM (mobile device management) profile or run a bootstrap server. Some device work remains, and all of it is due before the first user signs in.

**App release.** Every device runs the latest Claude Desktop release. The supported platforms are macOS, Windows, and Linux, with Linux in beta.

**MDM profile.** A Claude Desktop profile may stay on a device if its contents are narrow. It should set app-behavior keys and `forceLoginOrgUUID`, and nothing else. A profile that sets other keys needs the separate handling for devices with a managed profile.

**Network.** Devices must reach the required hosts, which extend the Firewall rules list for Claude Desktop 3P. The app needs `api.anthropic.com` at launch and while it runs. Sign-in adds six entries: `claude.ai`, `assets-proxy.anthropic.com`, `captcha.claudeusercontent.com`, `hcaptcha.com`, `*.hcaptcha.com`, and `challenges.cloudflare.com`.

**Effect of single sign-on on the allowlist.** If our users sign in with single sign-on, devices also need `api.workos.com`, `auth.workos.com`, and `sso.claude.com`. These are additions to the six sign-in entries and do not replace them, so the network team should know our identity decision before finalizing the rules.